A shared credit balance and a spend cap can each stop users in a Claude for Government organization from sending new messages, and they are cleared in different ways. The credit balance, which the organization draws from on a self-managed seat tier, is resolved once spent by Anthropic adding credits to the account. The spend cap, set by a tenant administrator, clears when the cap resets or when a tenant administrator raises it. In both cases, the user's step is to tell the organization owner.